Answers based on only some tabs of a spreadsheet model can be wrong because context is missing. Reading the whole workbook before replying avoids such mistakes and also supplies the grounding that later questions depend on. Claude in Excel works this way when asked about a model; the ASC 606 revenue workbook in Claude Academy's accounting tutorial had six sheets, and each was read before the explanation began.